`description` is an optional argument of the `anthropic_beta_bedrock_memory_store` resource in the Anthropic Terraform provider. It holds free text, up to 1,024 characters, that says what the Amazon Bedrock memory store contains. A memory store is a named container for agent memories. Since the text is shown to the agent in sessions that attach the store, it should be worded so that the agent finds it useful.

```terraform
resource "anthropic_beta_bedrock_memory_store" "example_beta_bedrock_memory_store" {
  name        = "User Preferences"
  description = "Per-user preferences and project context."
}
```